**Custom tools, MCP listings and web tools at `paused`**

Custom tool calls can be started by your own application, and a `paused` status on a self-hosted Claude Managed Agents server doesn't prevent that. Stop the application along with pausing the agent. Two other kinds of tool activity can carry on after a pause. MCP tool listings can retry, and web searches and fetches can run without appearing in the session history. For these, check the tool's own records rather than the history.